Beta callers of the plugins API had type references to update when version 1.21.0 of the Anthropic TypeScript SDK came out on 2026-12-14. A plugin installation setting's target dropped its `organization_member` variant. Six sets of error and details types also left the beta namespace and shed the Beta prefix, namely those for `plugin_name_taken`, `registration_pending`, `scan_failed`, `scan_pending`, `skill_name_taken` and `unsupported_charset`.